**`Illegal instruction` from Claude Code**

`Illegal instruction`, printed by `claude` or by the Claude Code installer, means the native binary uses CPU instructions that the processor doesn't support. Two causes are possible. One is an architecture mismatch, in which the installer downloaded a binary for a different kind of processor. The other is a missing instruction set on the processor itself. Switching to an alternative install method resolves neither, because those methods download the same native binary.